A logistics company wants to put stronger safeguards around the Claude-powered route assistant its dispatchers use. Before engineering starts, the legal team asks two things: is the offering finished, and which contract would govern it?

Enterprise Frontier Safeguards (EFS), which a company turns on for workspaces on Claude Platform, is currently in beta. It is made available under the organization's agreement with Anthropic. Examples of the governing documents are the Internal use only terms, the Commercial Terms of Service (anthropic.com/legal/commercial-terms) and the Service Specific Terms (anthropic.com/legal/service-specific-terms). The engineering lead can hand counsel those three names and state the release stage plainly: EFS is a beta offering, used under whichever such agreement the company holds with Anthropic.